# Bug report, closed as expected behavior: "`text_editor` never changes my file"

**Product:** Claude API, Anthropic-schema tools

**Reported behavior.** A developer added the `text_editor` tool to a request and asked Claude to fix a typo in a configuration file. The response arrived with `stop_reason: "tool_use"`, and the file on disk was unchanged. The developer expected Anthropic to make the edit, since Anthropic defines the tool.

**Analysis.** Anthropic publishes the schema for `text_editor`, but execution belongs to the application. The same holds for `bash` (shell commands), `memory` (scratchpad memory), `computer` (desktop control) and `browser` (browser control). All five are client-executed. The model cannot run the developer's code or touch the file itself; it only emits a structured request. The `tool_use` stop reason was that request, and nothing in the application acted on it.

**Resolution.** The application needs to complete the round trip:

1. Collect every `tool_use` block in the response, since there may be more than one.
2. Perform each requested edit in application code.
3. Return each output as a `tool_result` block so that Claude can continue.

**Reporter's follow-up.** "If I have to write the editing code anyway, I may as well define my own `edit_file` tool."

**Maintainer's reply.** The execution work is needed either way, because the execution model is identical for both kinds of tool. What differs is how well Claude uses the interface. The Anthropic schemas are trained-in: Claude was optimized on thousands of successful trajectories with these exact tool signatures. A custom tool with the same function would be called less reliably, and Claude would recover from errors with it less gracefully. We recommend keeping `text_editor` and adding the handler.